**Q: In a Win32 dialog using the Zoom Video SDK, I'm planning to set up the SDK when the dialog opens and hand over the video panels only when the user clicks start. Is that the intended split?**

Yes, that matches the Zoom plugin's UI Integration Guide for Zoom Video SDK Windows (anthropics/knowledge-work-plugins). On `WM_INITDIALOG`, the dialog procedure initializes the SDK and populates the device lists. On the start-video `WM_COMMAND`, it calls `StartVideo()`, gets both panels' window handles (HWNDs) with `GetDlgItem`, and passes them to the preview and remote-subscribe methods of the app's `ZoomSDKManager` class.

```cpp
case WM_INITDIALOG:
    InitializeZoomSDK();
    PopulateDeviceLists(hDlg);
    return TRUE;
    
case WM_COMMAND:
    switch (LOWORD(wParam)) {
    case IDC_START_VIDEO:
        g_pSDKManager->StartVideo();
        
        // Get HWND of video panel control
        HWND selfVideoHwnd = GetDlgItem(hDlg, IDC_SELF_VIDEO);
        g_pSDKManager->StartVideoPreview(selfVideoHwnd);
        
        HWND remoteVideoHwnd = GetDlgItem(hDlg, IDC_REMOTE_VIDEO);
        g_pSDKManager->SubscribeRemoteVideo(remoteVideoHwnd, "");
        break;
    }
```